XML tags with stop sequences is the output pattern used throughout the Claude Cookbook guide "Summarization with Claude". The prompt asks Claude to wrap its entire summary in `<summary></summary>` tags. The request then lists the closing tag in `stop_sequences`, a parameter holding strings that tell the model where to stop generating. Together they leave a summary that is easy to extract from the reply. In the Anthropic Python SDK, with `claude-sonnet-5-5`:

```python
prompt = f"""Summarize the following text in bullet points. Focus on the main ideas and key details:
{text}
Wrap your entire summary in <summary></summary> tags.
"""
response = client.messages.create(
    model="claude-sonnet-5-5",
    max_tokens=8192,
    messages=[{"role": "user", "content": prompt}],
    stop_sequences=["</summary>"],
)
```